**The four reply modes under `items.settings.reply_mode`**

`always_awake`, `automatic`, `mention_only` and `thread` are the four read-only nested attributes of `items.settings.reply_mode` in the `anthropic_beta_claude_tag_slack_workspaces` data source of the Anthropic Terraform provider (public beta). A reply mode is how Claude takes part in a channel. The nested schema of each of the four lists no attributes of its own. Only a channel stores a reply mode, so `reply_mode` is always null on a workspace.

```
items.settings.reply_mode.always_awake
items.settings.reply_mode.automatic
items.settings.reply_mode.mention_only
items.settings.reply_mode.thread
```